Something Claude saved as a workspace note from one public Slack channel can inform its work in another channel, because Claude Tag reads workspace notes in all of the workspace's channels. Besides these workspace-wide notes, which come from public channels, Claude maintains notes for each individual channel. Together, the per-channel notes and the workspace notes make up what Claude Tag calls memory.